The event sequence of an advisor consultation in Claude Managed Agents (beta), during which the primary thread gets guidance from a second model, usually runs:

1. `session.thread_created`
2. `session.thread_status_running`
3. `agent.thread_message_received`, carrying the advice
4. `session.thread_status_idle`, with `stop_reason: end_turn`
5. `session.thread_status_terminated`

This order is typical rather than promised: step 3 can come after steps 4 and 5, so neither of those confirms delivery. Amazon Bedrock has no advisor models.